**Q: Customers use our Claude-powered app, but they never prompt the model for open-ended answers. Does our EFS application include that app, and how is it set up?**

It does. A product is a promptable offering when people outside your company prompt the model and get open-ended responses back. Your app doesn't fit that definition, so the application for Enterprise Frontier Safeguards (EFS, in beta) covers it along with your internal use.

When you set up EFS for the app, use one user profile for the entire application. This holds for companies that apply from Claude Platform, Claude Platform on AWS, or Claude Models on Google Cloud (Anthropic managed).